After Claude Cowork repurposes a webinar, each draft appears as a separate file next to the transcript and slides, ready for local review before being published through the user's usual channel. This happens because the user first gathered the inputs in one place on their computer, for example `Webinars / apr-platform-overview` holding `platform-overview-transcript.txt`, `platform-overview-slides.pdf`, and optionally `attendee-questions.txt` and `brand-voice-guide.pdf`, and granted Claude access in the Claude desktop app. That location is called the working folder.